Whether you can refuse a tool call from outside the tool's own code depends on which SDK runs your Claude agent. With the beta tool runner in TypeScript, Java, PHP or Ruby, you can read the yielded assistant message, send it back yourself along with one `tool_result` per call, and keep the function from executing. This technique is called a take-over. Python and C# execute the function even after one, and the Go runner has none. A gate inside the tool's run function that returns a "user declined" result works in every SDK, and the manual loop is the recommended route for human approval.